**Reading events for all organizations in a tenant with one key**

One key can return events from every organization in a Claude for Government tenant, along with activity at the tenant level itself. Tenant administrators manage such keys in the tenant portal under Settings, where they can create new ones, see the list, and revoke them. This kind of credential is the tenant-level Compliance API key, which release 2026.09.11.1 introduced on the **Compliance API keys** page; since 2026.12.16.1 the page has been called **Admin API keys** wherever the beta tenant usage keys are available.